Money for testing is tight at a fitness-coaching app on the Claude API, and the lead developer proposes skipping the last confirmation round so that more speed ideas can be tried.

A measured latency search, which weighs many changes on an eval, makes the opposite choice. Budget for the final re-run is held back when the plan is priced, and the rest of the plan is cut before that reserve is touched. The reserve covers two things. One is a fresh full pass, meaning a run over the whole eval (less any tasks set aside) with the baseline, the current setup, included. The other is two rounds of removing each kept change once, the step that gives each change's share. The fresh pass supplies the numbers that get reported, so the coaching team trims its list of ideas and leaves the reserve whole.